**Which fields a Claude Code mod gets for settings hook events**

The fields a settings-file hook reads from stdin are, for most events, the same ones a mod finds on `e` when it handles the event with the `classic.` prefix; `e.transcript_path` on `classic.Stop` is an example. One event breaks the pattern. There `e` covers only the tool call, with the name in `e.tool` and built-in tool arguments as direct fields (for Bash, `e.command`), and that event is `classic.PreToolUse`. On managed machines and Team or Enterprise logins, the built-in guard by default skips these handlers in installed mods.